**How do I tell which Cowork scheduled task produced a session?**

*We have several Cowork tasks running on a schedule in the cloud. Do the runs show up in the Compliance API at all, and under whose name?*

They show up as remote sessions, meaning that the Compliance API's remote session endpoints for Claude Enterprise return them. Each run's session has the same owner as the task. To trace a session back, read its `scheduled_task_id` field, which identifies the task whose run started it. The field is part of the metadata from the remote session list endpoint. This applies to Cowork; runs of Claude Code cloud scheduled tasks usually aren't returned.